**Q: Quick check: an `anthropic_beta_workspace` only needs a name, and everything else is optional?**

Correct. In the Anthropic Terraform provider, `name` is the only required argument of `anthropic_beta_workspace`. The optional arguments are `betas`, `data_residency`, `deletion_protection`, `display_color`, `external_key_id`, `inference_data_privacy`, `tags` and `user_profile_id`. Of these, `display_color` is the hex color code that represents the workspace in the Anthropic Console, and `tags` holds user-defined string key-value pairs whose keys may not begin with `anthropic`. Here is a workspace with a name and two of the optional arguments:

```terraform
resource "anthropic_beta_workspace" "example_beta_workspace" {
  name          = "Workspace Name"
  display_color = "#6C5BB9"
  tags = {
    env  = "prod"
    team = "platform"
  }
}
```